**Design note: showing served status on a Claude Enterprise plugin dashboard**

The dashboard reads the Plugins API in an organization with content scanning on. For each plugin it shows whether the newest version is the one served to members.

*Pin state.* The `served_version_pinned` field is `false` by default, and the served version then normally tracks the newest one. The field name varies by SDK: `ServedVersionPinned` in Go and C#, `servedVersionPinned` in PHP and Java.

*Origin of the version.* On an unpinned organization-owned plugin, the route decides the timing:

- An upload through the API is normally served immediately.
- A save in claude.ai or a Git synchronization might wait for its content scan, stored while the served version holds still. If it does not wait, it is served immediately.
- A publish by a member or administrator is served and pinned once the publish goes through.

"Served" should not be displayed as "usable", because a version served immediately can leave members without the plugin during its scan and after a failed scan. The waiting state also needs to cover member-owned plugins, whose claude.ai saves and Git-synchronized versions can wait, and claude.ai saves on pinned plugins.

*Waiting versions.* While scanning is on, serving requires the version's `content_scan` to show `completed` with `pass` or `warn`, after which it normally happens with no one choosing. The dashboard promises no arrival and does not poll for `latest_version_id` to equal `served_version_id`, since a scan can fail or an upload can cancel the wait.

*Data source.* Scan status comes from `GET /v1/organizations/plugins/{plugin_id}/versions/{version}`, normally for the newest version. The plugin's `content_scan` does not cover a waiting version, and its `updated_at` might not move when one is stored.